**Where does the Anthropic Python SDK put the Google data controls for a user profile? I need to read them and then change them.**

They are nested several levels down in the beta namespace, at `client.beta.user_profiles.providers.google.data_controls`. Read them with `retrieve(user_profile_id)`, which is a GET request, and change them with `update(user_profile_id, **params)`, which is a POST request. The two methods share one path, /v1/user_profiles/{user_profile_id}/providers/google/data_controls, and each returns a `BetaGoogleManagedDataControls`.

```python
controls = client.beta.user_profiles.providers.google.data_controls
current = controls.retrieve(user_profile_id)
updated = controls.update(user_profile_id, **params)
```